Automatic creation of tasks, lists and outbound sequences is among the capabilities claimed in a Claude marketplace listing for a CRM (customer relationship management) plugin. For campaigns, the listed tools are `create-campaign`, `get-campaign`, `list-campaigns` and `update-campaign`. Lists are covered by `get-lists`, `create-list` and `update-list`. All seven tools are part of the Clarify plugin for Claude.